In Anthropic's claude-for-legal repository, the reg-feed-watcher skill of the regulatory-legal plugin grades enforcement actions by how closely they match the user. An action that matches the user's sector is material. One that matches a related practice is review-worthy. An action that matches neither becomes FYI or is skipped. Settlements follow a separate test: a novel theory or a big number makes a settlement review-worthy, and a routine settlement is skipped.